**Recording exactly what a new rule covers**

A developer building an internal admin console for a university wants to show what each new network rule for Claude permits. She planned to hard-code the defaults in her interface.

That isn't needed. Creating a domain entry (an allow or block rule on a Claude Tag Bundle) through the Claude Tag API, which is in beta and for Claude Enterprise organizations only, returns a `bundle_domain` object with the defaults filled in:

```json
{
  "type": "bundle_domain",
  "id": "apr_01Tk7mWb4XcQ9dF2yLs8Vn3e",
  "bundle_id": "capp_011CZkZjLP1cWxj5EtMmdgbq",
  "match": {
    "hosts": ["status.example.com"],
    "ports": [443],
    "methods": ["GET", "HEAD", "OPTIONS"],
    "path_patterns": null,
    "condition": null
  },
  "action": { "type": "allow" },
  "read_only": false,
  "created_at": "2026-12-16T10:12:45Z",
  "updated_at": "2026-12-16T10:12:45Z"
}
```

She stores the `apr_` ID for later reads and displays `match` directly. Her form can also offer a wildcard host, which matches subdomains, and path patterns, which match only some paths.